The Content Mapping Reference of the pitch-deck skill, in the Pitch Agent plugin of Anthropic's anthropics/financial-services repository, gives three verification questions for a market definition slide, the pitch deck slide that sets out which market segments are in and out of scope. It asks whether every segment has the appropriate symbol (✓ for included, × for excluded), whether key players are correctly assigned to segments, and whether the definition matches the source methodology.